Step 3 of `breakdown-to-next-report`, a skill in Anthropic's Claude for Manufacturing plugin, has Claude rank the likely causes of a breakdown. Each candidate comes with the evidence supporting it, the cheapest and fastest test that tells it apart from the others, and the expected fix. Every candidate must also cite the specific prior work orders behind it, which lets the technician read what was actually done last time. One without a citation is a guess and is labelled as such.